**Reading the size, planes and rotation of raw Zoom video on Windows**

An app that processes raw video from the Zoom Meeting SDK on Windows needs the dimensions, the pixel data and the orientation. Width and height come from `GetStreamWidth()` and `GetStreamHeight()`, both `uint32_t`. The three planes come from `GetYBuffer()`, `GetUBuffer()` and `GetVBuffer()`, each returning a `char*`. `GetBufferLen()` reports the total buffer length as a `uint32_t`, while `GetRotation()` returns the rotation angle as an `int`. All of these methods belong to `YUVRawDataI420`, as documented in the Zoom plugin's Windows reference in Anthropic's knowledge-work-plugins repository.